A Skill version's `id` (form `skver_...`) is the value to store after migrating off the Claude Skills API beta `skills-2025-10-02`, in place of the epoch-microsecond string used before; `latest` is the alternative. In Messages requests, a Skill reference accepts a version ID, `latest`, or, for Anthropic Skills, the catalog version. This Python `container` value uses a version ID:

```python
container = {
    "skills": [
        {
            "type": "custom",
            "skill_id": "skill_01AbCdEfGhIjKlMnOpQrStUv",
            "version": "skver_01AbCdEfGhIjKlMnOpQrStUv",
        }
    ]
}
```